**I was invited to an Anthropic Interviewer session. Is there a privacy policy just for that?**

Yes. The Supplemental Anthropic Interviewer Privacy Policy covers you whenever you take part in an Anthropic research study, survey, or interview. Anthropic Interviewer is the example the policy names, but its scope is wider than that one program: filling in an Anthropic survey or joining one of its research studies brings you under the same terms. What triggers it is your participation in the research. It sits on top of the main Anthropic Privacy Policy, so read the two together to see how your data from the session is handled.